**Q: Is there an Anthropic SDK for Rust, or do I have to hand-roll HTTP calls? If it exists, how old is it?**

It exists. The Anthropic SDK for Rust had its first public beta release on 2026-12-16, as version 0.1.0. It shipped as a beta, and new versions followed within days: 0.2.0 arrived on the same date, 0.3.0 on 2026-12-18, 0.4.0 on 2026-12-21 and 0.5.0 on 2026-12-22. Version 0.2.0 already carried breaking changes to error details, beta header values and beta telemetry destinations, so code written against 0.1.0 may need edits when you upgrade.